A deputy general counsel has decided the company will accept the risk on one policy shortfall instead of fixing it. He is editing the tracker by hand and needs to know which values the fields allow.

In the `gap-tracker.yaml` schema used by the gap-surfacer skill of Anthropic's claude-for-legal regulatory-legal plugin, the relevant lines read:

```yaml
gap_type: "partial"  # none | partial | full | new-policy | watch | comment-decision
due: 2026-06-01  # reg effective date, internal deadline, or comment deadline
status: "open"  # open | in-progress | closed | risk-accepted
```

His decision maps to `status: "risk-accepted"`, one of four statuses alongside open, in-progress and closed. `gap_type` describes the kind of gap and takes one of six values. `due` can hold a regulation's effective date, an internal deadline or a comment deadline.